The outreach-composer skill, from Anthropic's Small Business plugin, turns an owner's writing samples into a voice profile made of specific, imitable traits. These are sentence length, greeting and sign-off habits, contractions, whether the owner uses exclamation marks, how direct the ask is, what the owner calls their own product, regionalisms, and the things the owner never does. The skill then saves the profile so that every later run inherits it.